**Q: My app has to read images and write some code. I assume that means Opus, since the faster, cheaper Claude models only do plain text?**

That assumption is wrong. Claude Opus, Claude Sonnet and Claude Haiku, the three Claude model families, all share Claude's core capabilities, including text generation, coding and image analysis. Needing image analysis or code generation therefore doesn't force you onto Opus. The families differ in how they balance intelligence, speed and cost. Opus fits when the work calls for strong reasoning, Haiku fits when you need the fastest responses, and Sonnet fits when you want a balance.